**Q: I fixed a bug in anthropic-sdk-csharp and the formatter also corrected a bunch of line endings. How should I package all this?**

Separate the two. The CLAUDE.md guide of the anthropic-sdk-csharp repository asks that formatting-only churn go in its own commit, and it counts line-ending fixes as part of that churn. Your bug fix then stands in a commit without the formatting noise. At the pull request level, the guide asks for one logical change per PR, opened against the current default branch (`main` on the public repo). If you are tempted to bundle in further unrelated work, note the guide's warning that big mixed PRs tend to get sent back to be split.